A .NET application that uses Claude Platform on AWS sets its workspace ID either through the environment variable `ANTHROPIC_AWS_WORKSPACE_ID` or through `WorkspaceId` on the client. Support for this platform in the Anthropic C# SDK is in beta and lives in its own NuGet package, `Anthropic.Aws`. The client class to use from that package is `AnthropicAwsClient`.

```bash
dotnet add package Anthropic.Aws
export ANTHROPIC_AWS_WORKSPACE_ID="your-workspace-id"
```